Before his colleagues add anything new to Claude, Devin, the IT administrator at a travel agency, writes down which web addresses it talks to. A coworker has asked to use the Voiceflow plugin from the Claude plugin marketplace, so Devin needs to know what it connects to.

The plugin's listing on claude.com answers this under "What's included." The Voiceflow plugin for Claude includes two connectors, each a link between Claude and an outside address. The connector named "Voiceflow" connects to mcp.voiceflow.com. The connector named "Voiceflow Knowledge" connects to www.voiceflow.com.

Devin therefore records two hosts in his notes, mcp.voiceflow.com and www.voiceflow.com, and writes the matching connector name beside each. Both come as part of the same plugin, along with its six listed skills.